The pitch-deck skill, part of the Pitch Agent plugin in Anthropic's financial-services GitHub repository, tells Claude how to proceed when the data for an investment banking deck has inconsistencies or conflicts. Data explicitly provided in the task files takes priority and is used first. If Claude draws on other sources, such as web search or external documents, it flags this to the user. Any discrepancies are documented explicitly, and a footnote is added to explain the choice of data source.